A revenue analyst wants to pull Zoom IQ conversations into a report, with basic details, interactions, content analysis and scheduled meetings. Nothing needs to be uploaded or deleted.

The classic OAuth scopes reference in the Zoom plugin for Claude, part of Anthropic's anthropics/knowledge-work-plugins repository, names two read scopes (OAuth permissions) for this. `iq_conversation:read` is described as "View your conversations information", and `iq_conversation:read:admin` as "View all conversations information". Both are associated with these APIs:

- List conversations
- Get conversation information
- Get conversation interactions
- Get conversation content analysis
- List scheduled meetings

The first four also appear in versions marked [Deprecated], while List scheduled meetings is listed only once, with no deprecated version. For a report on his own conversations the "your" scope matches, and for a report on all of them the `:admin` scope matches.